**I'm uploading only a few plugin versions a minute, nowhere near 60 writes, and still saw a 429. Is my counter wrong?**

Your counter may be fine. The Plugins API for Claude Enterprise returns `429` for reasons beyond the per-minute request limits. An upload, a change to the served version (the version members receive), or a marketplace validation can return `429` with `retry-after` when the service briefly has no capacity for another one. An upload also returns `429` when your organization has exceeded its content-scan rate.

You don't need separate code paths for these causes. Handle every one the same way: wait the number of seconds in `retry-after`, then retry the request.